**How do I make a single word bold or italic in a chat message sent through Zoom's Windows Meeting SDK?**

You style a range of character positions on the message builder, `IChatMsgInfoBuilder`. The Windows chat example in the partner-built Zoom plugin (Anthropic's knowledge-work-plugins repository) calls `SetBold(start, end)` and `SetItalic(start, end)` after `SetContent` and before `Build()`. Its comments describe positions as 0-indexed, and the end argument is one past the last styled position: `SetBold(14, 18)` is annotated as positions 14-17, and `SetItalic(32, 38)` as positions 32-37.

```cpp
const wchar_t* content = L"Hello, this is BOLD and this is italic";
builder->SetContent(content);
builder->SetReceiver(0);
builder->SetMessageType(SDKChatMessageType_To_All);
builder->SetBold(14, 18);
builder->SetItalic(32, 38);
IChatMsgInfo* msgInfo = builder->Build();
```

Count offsets yourself before copying: counted from 0, "BOLD" in that string starts at index 15, one later than the example's comment says.